**How do I keep a Claude Managed Agents run from overspending? And if I set the amount to "500", that's $500, right?**

No, "500" is $5. The amount of a budget in Claude Managed Agents (beta) is expressed in cents.

The setting is `budget` (`Budget` in the C# and Go SDKs), and it acts as a cap. Set one on each session and on each deployment, sized to what you expect a run to cost. If you expect a run to cost about $5, size the amount around "500". Pair the cap with a webhook alert that fires when a session reaches its budget, so you hear about runs that hit the limit.